An economics instructor preparing a new syllabus finds that most of his planning time goes to blocking students who might misuse AI. He asks himself whom the course is really designed for. Jeff Rubin, Chief Digital Officer at Syracuse University and a teacher there for 30 years, took a clear position on this in Anthropic's Q&A about Syracuse and Claude. He said cheating is not new and has been around as long as education. His view was that teachers should not teach to the group that wants to cheat, and should instead teach to the students who want to learn. For those students, Rubin argued, AI means they can learn even more, faster. Applied to the instructor's syllabus, Rubin's view would put the motivated students at the center of the design.